Two URLs deserve a side-by-side look when Anthropic turns down a SPIRE workload's token: the one registered as the federation issuer and the one in SPIRE Server's `jwt_issuer`. Disagreement there is behind more failures than anything else on the SPIRE side. To confirm the diagnosis, use the Claude Console's authentication history page (`https://platform.claude.com/keys/workload-identity?tab=history`), which records the deny reason. The page is needed because a failed Workload Identity Federation exchange returns only an opaque error to the caller: `401` `authentication_error`, message `Authentication failed`.